Three tools, `create_trial`, `get_trial` and `gateway_status`, make up the tool list of one Claude marketplace plugin. Two of the names end in `_trial`, while the third refers to a gateway's status. The plugin that provides them is Jedox, which connects Claude to AI-driven software for performance management and FP&A, short for financial planning and analysis.